A Primary Owner on a Claude Team or Enterprise plan might turn on "Allow members to export their own data" and then find no way to export only their own chats. This is expected: that role uses the full organization export under Organization settings > Data and privacy, and the personal "Export data" button stays hidden from Primary Owners regardless of the setting.